An LLM gateway forwards Claude Code's requests to an underlying model provider, and a session that authenticates through one gets the feature availability of that provider. The exception is any feature that Claude Code itself turns off: whenever `ANTHROPIC_BASE_URL` points at a host other than `api.anthropic.com`, Claude Code disables features such as Remote Control, whatever the gateway forwards. Some features, such as the Advisor, work only if the gateway forwards requests intact. The Advisor is deprecated and turns off starting in January 2027.